The marketing lead of a wedding-planning website sends three requests about the login page: set "Sign up with Claude" in the site's script typeface, tint it blush pink, and make the little logo bigger than the words.

None of the three is allowed. The Claude button belongs to Claude Platform OAuth, a prerelease Beta Service whose endpoints, parameters and behavior can change, and which might not be suitable for production use. The button shows the Claude logo before its words and exists in two versions, light and dark. A developer may change exactly two things about its look: which version appears, and how large the button is. The font, the colors and the logo's size relative to the words stay as Anthropic specifies. The site can therefore pick the light button and enlarge the whole of it, logo and words together.